Nothing on the server passes a declined request along to a second model when that request is part of a Claude batch (many Messages API requests run asynchronously). The job falls to the developer's own code, since server-side fallback does not exist for batches. Finding the affected requests means looking inside the successful results: when a safety classifier declines a batch request, the result is still reported as `succeeded`, and the marker is its message's `stop_reason`, which has the value `refusal`.